Before a theatre's prop-inventory assistant can call the Claude API, its developer must fill in the workload's name on an access rule, and the infrastructure team says that names follow their own layout. That layout is a custom SPIFFE ID template in Idira Secure Workload Access (SWA), and the rule is a Workload Identity Federation rule.

Work out the ID that the template should produce, create the rule with it, and then confirm it by checking the claims of a JWT-SVID, the short-lived token that SWA issues. With spiffe-helper writing the token file, run this where the workload runs:

```bash
jq -rR 'split(".")[1] | gsub("-";"+") | gsub("_";"/") | @base64d | fromjson
 | {iss, sub, aud, lifetime: (.exp - .iat)}' "$ANTHROPIC_IDENTITY_TOKEN_FILE"
```

The `sub` value should be the SPIFFE ID that the rule matches.